**Three empty rounds, then a confirmation**

How long should an automated tuning search keep trying? One answer is to quit after three rounds in a row yield nothing and to re-test the best configuration on fresh runs. A round counts as productive only under two conditions: its single proposed change, run on the whole task set, shifted the number, and the predicted cause is visible in the usage data. That is how the `hillclimb` command in the Claude API skill decides what to keep and when to stop.